Fifteen tools make up the tool list of one crypto plugin in the Claude marketplace on claude.com. The count includes a plural and a singular transaction tool, `revx_get_transactions` and `revx_get_transaction`, along with `revx_get_sub_accounts` and `revx_get_trading_volume`. The remaining eleven deal with balances, orders and market data. This 15-tool plugin is Revolut X.